**Trying a modified action in a real workflow**

To see a change run in a real GitHub Actions workflow, a contributor creates a test repository and references their branch on the workflow's `uses` line, written as `uses: your-username/claude-code-base-action@your-branch`. This check comes in addition to testing locally, which is done by running the script `./test-local.sh`. Both steps are what contributors follow when modifying Claude Code Base Action, the GitHub Action in the anthropics/claude-code-action repository that runs Claude Code in workflows.